Before a youth arts nonprofit connects anything new to Claude, its volunteer IT coordinator writes a short note for the board naming every tool the addition brings. The grants team has asked for a grant management connection, and he needs the exact list.

The connection in question is Instrumentl, an integration for nonprofits in the Claude marketplace with the tagline "Find, evaluate, and manage your grants." Its listing at claude.com/marketplace/plugins/instrumentl has a Tools heading with six entries, which he can copy exactly:

- `get_current_account`
- `get_grant`
- `get_match`
- `list_grants`
- `list_project_matches`
- `list_projects`

Three of the names begin with `get_` and three begin with `list_`, and they refer to the current account, grants, matches and projects. The Instrumentl listing gives these tools by name only, so his note records the six identifiers as written.